**Speed or savings: is there a Claude option that gives me both? Half my traffic is interactive and half runs overnight.**

Fast mode and the Batch API can't be combined on the same request, so split the traffic. Fast mode delivers up to 2.5x higher output tokens per second and charges a premium for it; Claude Opus 5.6, for example, costs $8 input / $40 output per million tokens in fast mode, against a standard $4 / $20. The Batch API processes large volumes of requests asynchronously at 50 percent off input and output tokens. Because fast mode is not available with the Batch API, each workload gets one or the other: consider fast mode where people are waiting on the response, and batch for the overnight jobs.